# How Claude Console Billing Works

A Claude Console account gives an organization one billing relationship for three things: the Claude API, the playground and Claude Code when it is used through that account. Anthropic collects payment in one of two ways. Most organizations pay with prepaid usage credits. Organizations that have an invoicing arrangement receive a monthly bill instead.

## Prepaid usage credits

A prepaid usage credit is money placed on the account ahead of time. The order matters: the organization buys credits first and uses the Claude API afterward. As requests run, the credits are applied to that usage at Anthropic's current pricing. Purchased credits cover API access, playground usage and Claude Code.

## Which requests cost money

Charges apply only to successful API calls and completed tasks. A request that fails is not billed.

One case sits outside that rule. Suppose a request is proceeding normally and would have succeeded, but the client drops its connection or times out partway through. The application never gets its result, yet the request is still charged. A developer who sets a very short client timeout can therefore spend credits on answers the application abandoned.

## When the balance is gone

An organization on prepaid credits that uses up its balance loses the ability to call the Claude API and to use the playground. Both stay unavailable until someone adds more credits.

| Situation | Result |
|---|---|
| API call succeeds | Charged |
| Request fails | Not charged |
| Client disconnects or times out during a request on track to succeed | Charged |
| Prepaid credits run out | No API calls or playground use until credits are added |